A marathon training companion is being rebuilt from an old prototype. It remembers each runner's progress, searches for races, fetches course pages, computes pace splits and streams tool inputs. The prototype's HTTP wrapper attaches several beta headers, and the developer wants to know which ones the rebuild still needs.

For these features on the Claude API, none. As of February 17, 2026, five of them required no beta header:

- the memory tool
- the web search tool
- the web fetch tool
- the code execution tool
- tool use examples

Fine-grained tool streaming dropped its header earlier, on February 5, 2026, and that change covered every model and platform.

The developer can remove the headers that were added for those six features. Any header that belongs to a different feature has to be checked separately before it is deleted.